Moving a feedback classifier between a Fable model and a Mythos model on Claude Platform keeps schema-matching JSON available. `claude-fable-5` and `claude-mythos-5` both offer it, as do `claude-fable-5-1` and `claude-mythos-5-1`, and likewise `claude-fable-5-2` and `claude-mythos-5-2`. A seventh model, `claude-mythos-preview`, offers it as well. All seven are supported models for structured outputs, where the request supplies a JSON schema and the reply follows it.